One change to a Claude application adds cost and shortens the wait, while another, such as moving to a smaller model or producing fewer output tokens, lowers cost. Combined, they may leave the per-task total no higher than it is today. An expected offset isn't enough, though: the measured total has to stay within the limit, and quality has to hold. A pairing that passes both tests satisfies the "No extra cost" limit in `/claude-api latency-optimize`, since that limit is applied to total cost per task.